Before wiring recovery logic into a math homework helper, a developer wants a minimal Python script confirming that her request for discarding outdated reasoning is well formed.

The Claude API setting is `prefix_mismatch_behavior`. It decides what happens to thinking blocks that fail the prefix check, meaning `system`, `tools`, or an earlier message changed after Claude produced them. It is a beta setting, so the Python SDK call uses `client.beta.messages.create` with the header in `betas`:

```python
client = anthropic.Anthropic()

response = client.beta.messages.create(
    model="claude-opus-5-6",
    max_tokens=16000,
    thinking={
        "type": "adaptive",
        "block_binding": {"prefix_mismatch_behavior": "drop_block"},
    },
    messages=[
        {
            "role": "user",
            "content": "What is the greatest common divisor of 1071 and 462?",
        }
    ],
    betas=["thinking-binding-controls-2026-08-01"],
)

print(f"Input transformations: {len(response.input_transformations or [])}")
```

This request to Claude Opus 5.6 prints a count of zero, which is expected. A first turn has no earlier thinking to send back, so `input_transformations` is empty.